**Q: How can a stateless MCP tool ask the user something halfway through a call?**

It ends the call and lets the client start another. SEP-2322, the Model Context Protocol proposal for Multi Round-Trip Requests (created 2026-02-03), gives ephemeral tools, which accumulate no server-side state, a four-step workflow:

1. The client sends a tool call.
2. The server returns a single incomplete response, which may contain input requests and request state. This terminates the original request.
3. The client sends a new, completely independent tool call carrying the input responses and the request state.
4. The server returns the final tool call result.

Persistent tools follow a slightly different workflow that uses Tasks. The SEP is Final, and later protocol changes appear only in the current MCP specification.